Budget season has arrived for a customs-paperwork assistant, and its lead must say whether moving to a newer Claude model belongs under savings or under quality improvements. The answer depends on the workload's regime. An eval can be ordinary or frontier-hard, and that decides whether upgrading works as a cost lever or a quality lever. One bounded probe settles it: run the eval on the entry cell of the model × effort walk, meaning the highest cost-plausible new-generation tier at low effort, against a quality floor registered before the run. In two measured migrations, that cell passed on the ordinary-workload eval and failed on the frontier-hard one. If her score lands within the eval's run-to-run noise of the floor, whether as a pass or a fail, it needs a repeat before she acts on it.